**Default toolset of `cma-sandboxes` pods**

`cma-sandboxes` is Anthropic's Helm chart for running one Claude Managed Agents (beta) sandbox per session on your Kubernetes cluster. Its published sandbox image is Alpine Linux with `bash`, `curl`, `jq`, and the `ant` CLI. That set can't grow through package installs while a session runs, because the chart starts the image as a non-root user and makes the root filesystem read-only.